**Keeping labeled files and email away from Claude**

To stop Claude Desktop from reading or editing labeled Microsoft 365 content, an administrator lists Microsoft Purview sensitivity labels in the local Microsoft 365 connector's configuration. A request is blocked when the item's label is on that list. Checked items are SharePoint and OneDrive files in Word, Excel, PowerPoint, PDF, and MP4 formats (by extension) and Outlook messages and drafts, whose attachments are blocked with them. A Word, Excel, PowerPoint, or PDF attachment can be blocked by its own label even when its email has none, except in the older `.doc`, `.xls`, and `.ppt` formats. The list's field is `sensitivityLabels`.